**Trimming a project search result before Claude sees it**

Say a project search tool could send back dozens of columns per match, while Claude's next step depends only on the title, the status and a way to refer to the project. Returning everything would use up context and bury the useful values. Send those few fields, and identify the project by a slug or UUID, which is semantic and stable, instead of an opaque internal reference. For Claude API tools, this is described as returning only high-signal information.